Ingrid's helpdesk bot prints the first reply it receives, and for "What is the status of order O2?" that reply holds no status. She needs to tell a request for a lookup apart from a finished answer.

The `stop_reason` field of a Claude API response makes that distinction. In the Claude Cookbook's Python customer service agent recipe (April 3, 2024), whose code sets the model to `claude-opus-5-5`, the value `"tool_use"` means Claude wants a client-side tool run, that is, one of the developer's own functions. The recipe therefore loops:

```python
while response.stop_reason == "tool_use":
```

Inside the loop, the code runs the requested tool, sends the result back with another `client.messages.create` call, and checks the new response. In the recipe's sample output, the order question first yields `tool_use`, and the final answer, reporting the status "Processing", arrives with `end_turn`.